A Workspace is represented in the Anthropic Console by a color written as `#` followed by exactly six hexadecimal digits, upper or lower case, such as `#6C5BB9`. That format is the pattern `^#[0-9A-Fa-f]{6}$`, seven characters at most, and the value is sent as `display_color` to the Claude API's Update Workspace endpoint. A new title for the Workspace can't be empty or exceed 255 characters, and it goes in the same request's `name` field.